**We're only going from Claude Opus 5.5 to Claude Opus 5.6. Does our response handling for JSON schemas and strict tools really have to change?**

Yes, even for that small step. Claude Opus 5.6 can return the stop reason `schema_enforcement_failed` when a structured outputs or strict tool use response doesn't match the schema. Claude Opus 5.5 never returns it, and neither do Claude Opus 5, 4.8, 4.7, 4.6, 4.5 and 4.1 or Claude Sonnet 5.5 and 5. Amazon Bedrock returns an error in its place.

Upgrade to the latest version of your SDK, then make the stop reason the first thing your handler reads. Use a JSON output only when it's `end_turn`. Run tool calls only when it's `tool_use`.